**Q: How does the virtual camera sample for Zoom's Linux Video SDK pace its frames, and how does it shut down?**

In the Zoom plugin's example, from its Linux Video SDK guide in Anthropic's knowledge-work-plugins repository, the virtual camera class implements `IZoomVideoSDKVideoSource`. Its `onStartSend` method loops while the `sending_` flag is true, passing a YUV420 frame to `sendVideoFrame` on the stored sender and sleeping 33 milliseconds between frames for about 30 FPS. `onStopSend` sets `sending_` to false, and `onUninitialized` sets the sender pointer to `nullptr`.

```cpp
void onStartSend() override {
    while (sending_) {
        char* yBuffer = /* Y plane */;
        char* uBuffer = /* U plane */;
        char* vBuffer = /* V plane */;

        sender_->sendVideoFrame(yBuffer, uBuffer, vBuffer,
                               width, height, 0, rotation);

        std::this_thread::sleep_for(std::chrono::milliseconds(33));  // ~30 FPS
    }
}

void onStopSend() override {
    sending_ = false;
}

void onUninitialized() override { sender_ = nullptr; }
```